**Decision guide: dictation, voice mode or a Claude Code voice call?**

Claude offers several ways to use your voice, and the right one depends on where you are working and whether you want Claude to answer aloud.

**You want to enter a prompt without the keyboard.** Use dictation. It converts what you say into text, so speaking replaces typing.

**You want a spoken exchange in a Claude chat.** Use voice mode, a full two-way conversation in which you talk and Claude talks back. In the new Claude experience it works in any conversation, even one where Claude is in the middle of a task.

**You are in Claude Cowork.** Dictation is the available choice there, because Cowork does not offer voice mode.

**You are working in Claude Code.** Start a voice call. Claude replies out loud and hands your requests to the session, while permission prompts and plan approvals keep appearing on screen for you to answer. Voice calls are a beta feature for Pro, Max, Ultra and Team plans, on the web, in Claude Desktop and on Claude Mobile for iOS and Android.

**Your organization has disabled voice mode.** On Team and Enterprise plans, an Owner or Primary Owner can switch it off under Organization settings > Capabilities. That same switch disables Claude Code voice calls. Dictation and read aloud are not turned off by it, so dictation still lets you speak your prompts.